When a protocol cites an earlier trial that shaped its design, the entry carries that trial's ClinicalTrials.gov identifier, written `NCT[number]`, after the authors, title, journal, year, volume and pages. Key publications about the disease, how the intervention works and prior studies follow either AMA or Vancouver style. These two rules apply to categories B (similar clinical trials) and D (background literature) of the References that Claude writes under the clinical-trial-protocol skill in Anthropic's anthropics/healthcare repository.